**I use Claude Code in VS Code on my Max plan and I'd like to know how close I am to my limits. Where do I look, and can I tell what's using them up?**

Run `/usage` by typing it in the prompt box of the extension's chat panel. Because you signed in with a claude.ai subscription, the dialog displays bars for your plan limits along with a breakdown of what counts against them. The **Claude.ai subscription** sign-in covers Pro, Max, Ultra, Team, and Enterprise plans.

The dialog follows your sign-in method. Someone using an API key or a third-party provider has no plan limits, so they see the session's cost and token usage in place of the bars.